**Q: I use a screen reader. A colleague told me I have to switch on an accessibility mode before Claude Code is usable in VS Code. Is that right?**

That's true only for the terminal interface. The chat panel in the Claude Code VS Code extension works with screen readers without any setup, as long as you run extension version 2.1.236 or later. There's nothing to enable in the panel.

Your colleague may be thinking of the Claude Code CLI, the command-line version that runs in a terminal. It has a separate screen reader mode, and you do need to turn that on when you use the terminal interface. If you stay in the chat panel, confirming your extension version is the only check to make.